"When someone taps the button to join a call, what happens next, and in what order?" Daniel, a backend engineer newly assigned to a real estate firm's iPhone app, needs the answer to see where his server fits.

The Zoom plugin, a partner-built Claude plugin in Anthropic's knowledge-work-plugins repository, includes an iOS architecture guide for the Zoom Meeting SDK with a reference flow of four stages:

```text
iOS UI -> Meeting Coordinator -> Backend Sign Service -> Meeting SDK
```

The flow begins in the iOS UI, passes to a Meeting Coordinator, continues to a Backend Sign Service, and ends at the Meeting SDK. Daniel's work is the third stage, which comes after the coordinator and before the SDK. The guide separates out a backend signature/token service in order to keep security-critical logic server-side.